**Porting upload code from the hosted service to your own server**

Upload code written for the hosted service needs one change to run against the preview Files API on a self-hosted Claude Managed Agents server. Left as it is, the code receives `400` responses. The same status comes back for listing files, reading them, downloading them, or using one, for example in a message. What those requests lack is the beta named `self-hosted-files-2026-12-09`, so add it to each of them.